The `server-side-fallback-*` beta headers aren't portable switches for fallback credit, the Messages API beta that discounts a retry on another model after a refusal. Although the Claude API accepts them for this purpose, three platforms leave them off their lists: Amazon Bedrock, Amazon Bedrock (bedrock-runtime) and Claude Models on Google Cloud (Google managed). An integration that relies on `server-side-fallback-2026-07-01` or `server-side-fallback-2026-06-01` can't count on it after moving to one of the three. The listed replacements are `fallback-credit-2026-07-01` and `fallback-credit-2026-06-01`.